Every few weeks a clinical research coordinator asks Claude to turn meeting notes into a site update, and each time he digs out a page of formatting steps to paste in. The steps matter for that one job only. They would be clutter when he asks Claude about scheduling or drafts an email.

A skill suits this. In Claude, a skill is a set of standing instructions for one kind of job, which the user can trigger when helpful. Claude loads the instructions when the skill is triggered. He puts his formatting steps into a skill and triggers it when an update is due.

Global instructions would be a poorer fit, because they are included in every chat and take up room each time. A skill takes up little room in Claude's context window until it is used.